So that C# code hears about Zoom session changes that start in native callbacks, the example wrapper class `ZoomSDKManager` defines a bridge method that fires a managed event:

```cpp
void OnSessionStatusChanged(String^ status, String^ message) {
    SessionStatusChanged(status, message);
}
```

In the Zoom plugin's "SDK Wrappers and GUI Integration" guide, part of Anthropic's knowledge-work-plugins repository, the delegate type behind that event is `public delegate void SessionStatusChangedHandler(String^ status, String^ message)`, and the member exposed to C# is declared as `event SessionStatusChangedHandler^ SessionStatusChanged`.